**Verifiable document answers for Foundry users**

Prompting Claude to quote its sources is one way to get evidence into an answer, but a developer working on Microsoft Foundry has a built-in alternative. The Messages API there can return parsed references with a `cited_text` field, which holds the passage extracted from the document and does not count toward output tokens. This is the citations feature, and Microsoft Foundry offers it for all models.